The `multiagent_20261001` block in Claude Managed Agents (beta) divides its settings among members with separate jobs. `subagents` holds the roster, the agents that a coordinator delegates to. `workflows` controls dynamic workflow runs, which handle work with many pieces. `advisor` holds an advisor, which the agent consults mid-turn and which is never a roster entry. Amazon Bedrock accepts only the older `coordinator` type and has no advisor models.

```python
multiagent={
    "type": "multiagent_20261001",
    "subagents": {"type": "enabled", "predefined_agents": [reviewer.id]},
    "workflows": {"type": "enabled"},
    "advisor": {"type": "enabled", "model": ...},
}
```